**Finding out which connected tools are working**

Marcus, a QA engineer, has wired three outside services into Claude Code. His way of testing them is to open a session and ask questions until something fails.

A faster check exists for these services, which are MCP (Model Context Protocol) servers that supply Claude Code with extra tools. One terminal command lists the configured servers, each with a status indicator:

```bash
claude mcp list
```

`✔ Connected` means the server is ready to use. `✘ Failed to connect` means the server didn't respond. `✘ Connection error` is a different failure, in which the connection attempt threw an error. If Marcus sees the check mark on two servers and `✘ Failed to connect` on the third, he knows which one to troubleshoot before starting a session. Other statuses cover cases such as a server that needs authentication or awaits approval.